**Design note: how far each setting reaches around Claude Code subagents**

Several mechanisms affect subagents from outside a single delegation, and each has a different reach.

*The whole session.* Plugin subagents ignore the `permissionMode` frontmatter field, so a user may turn to permission rules to give one the access that it needs. Rules added to `permissions.allow` in `settings.json` or `settings.local.json` serve that purpose, but they cover the entire session and can't be treated as a grant to that plugin subagent alone.

*Every subagent except a fork.* In non-interactive mode, `--append-subagent-system-prompt` (Claude Code v2.1.205 or later) adds text to the end of each subagent's system prompt. Nested subagents are included. A forked subagent is left out, since it reuses the conversation's own prompt. For text that is too long to pass on the command line, `--append-subagent-system-prompt-file` takes the path of a file holding it and replaces the inline flag; it needs Claude Code v2.1.261 or later.

```bash
claude -p --append-subagent-system-prompt-file ./house-style.txt "Review my changes"
```

*Part of a teammate's setup.* A subagent definition can also shape a teammate in an agent team. You name the subagent type in the request that asks Claude to spawn the teammate, and Claude Code applies parts of the definition to that teammate. Which scopes are usable and which parts carry over varies with the display mode, so a design shouldn't assume that the teammate is configured identically to the subagent.